**I'm new to this. When a sandboxed command fails in Claude Code, will Claude always ask me before trying again without the sandbox?**

Not always. By default, Claude can request to retry a command outside the Bash sandbox, for instance after the command fails, and who answers that request depends on your setup. In the Manual permission mode, you see a prompt, and in a terminal its title contains the word **unsandboxed**. Three things can approve the request without showing you anything: a matching allow rule, the classifier that reviews Claude's actions in auto mode, or `bypassPermissions` mode. To keep such retries in the sandbox, turn on strict sandbox mode. Excluded commands and commands you type after `!` can still run outside it.